Running Claude Science (beta) code on your own computer takes your permission in the Claude desktop app. If you said no when the app asked, go to **Settings > Desktop app** and switch on **Allow Claude access to this computer**. If the app is asking you now whether Claude can use the computer, answer with **Allow for 30 days**.